The finance lead at a furniture retailer asks a developer a direct question: what is the most that the product description generator could cost in Claude API usage in one month? The developer begins multiplying per-minute traffic allowances by the number of minutes in a month to get an upper bound.

The Claude API has a figure that answers the question more directly. A spend limit is the maximum monthly cost for API usage, and each usage tier has one. Usage tiers are the levels into which the API's limits are organized, and an organization is placed on one automatically. The spend limit is measured in cost over a month, whereas rate limits count requests and tokens per minute.

The developer can read the organization's spend limit in the Claude Console at `https://platform.claude.com/spending/spend-limits` and report that value.